**Claude Tag scheduled jobs and missing connections**

A scheduled job in Claude Tag, which is Claude working in Slack, can be missing a connection that an admin added. The fix is to edit the schedule or recreate it. This differs from an ordinary thread, where you can ask Claude to use the service by name or start a new thread that picks up the connection on its own.